MLflow Skills, a plugin in the Claude marketplace that is used from Claude Code, includes capabilities for both diagnosing and assessing AI agents. Its listing describes trace analysis and debugging, whose purpose is to root-cause agent failures. It also describes structured agent evaluation, which works with two kinds of scorers: custom ones and built-in ones. The plugin requires MLflow 3.8+.